A model migration, a prompt rewrite and a newly added tool have one thing in common: each alters a Claude app, and the developer needs to know whether the result is an improvement. The means of finding out is an eval, which feeds input examples to the app and grades what comes back. To have one built, a developer runs `/claude-api build-eval`, a command in the `claude-api` skill.